`model`, `system`, `tools`, `mcp_servers` and `skills` make up the list of overridable fields in `agent_with_overrides`, the object that customizes an agent for one Claude Managed Agents (beta) session. A request may include any combination of the five. Each one it omits comes from the agent version that the session references. In this Python call only `skills` changes, so the other four are inherited:

```python
session = client.beta.sessions.create(
    agent={"type": "agent_with_overrides", "id": agent.id, "skills": []},
    environment_id=environment.id,
)
```